A signed-out Claude Enterprise member can still have Claude Code activity in the cloud. Their routines triggered by a schedule or by GitHub events go on launching sessions, and existing cloud sessions continue, whether Anthropic hosts them or they run in one of your self-hosted environments. Work that is under way at sign-out time or begins shortly afterward can fail without ending the session. This holds for both sign-out methods: the **Sign out everywhere** action in claude.ai and the beta Admin API request `POST /v1/organizations/users/{user_id}/sign_out`.